The Cost Optimization page of the Claude Platform docs, at `https://platform.claude.com/docs/en/about-claude/models/optimizing-for-cost-and-intelligence.md`, presents measured cost levers. It includes cache and batch savings, cost-per-task comparisons across effort levels and models, budget controls and multi-model guidance. Time is a topic there as well: the page explains how to tell the model that time matters and how to show it the elapsed time.